**The `slws_` identifier in a setting's origin**

An identifier starting with `slws_` names a workspace in the public-beta Anthropic Terraform provider's data source for Claude Tag Slack workspaces, `anthropic_beta_claude_tag_slack_workspace`. Where the workspace is given as the settings level for the `model` or `reply_mode` value, this identifier appears in a read-only String called `slack_workspace_id`, inside the `slack_workspace` member of `sources.model` and of `sources.reply_mode`. It differs from the like-named `find_one_by.slack_workspace_id`, which takes Slack's own identifier for a workspace.

```
data.anthropic_beta_claude_tag_slack_workspace.example.sources.model.slack_workspace.slack_workspace_id
data.anthropic_beta_claude_tag_slack_workspace.example.sources.reply_mode.slack_workspace.slack_workspace_id
```